**I ran three prompts, Claude used my custom skill every time, so I'm calling it tested. Anything I'm missing?**

Yes. A handful of prompts proves that the skill loads, which is a different question from whether Claude's answers improve when it does. You haven't measured the second one yet.

For that, use `skill-creator`, a skill published by Anthropic for writing and testing other skills. You and Claude agree on a set of test prompts, `skill-creator` runs your skill on them, and it shows you what came out. It then helps you revise the skill based on those results. It works in chat, Cowork and Claude Code, and it lives in Anthropic's skills repository at github.com/anthropics/skills.